Relocating a Claude Managed Agents (beta) webhook handler calls for a second endpoint, not a forwarding response. Register the new URL with the event types of the old endpoint, remove the old endpoint, and put the new signing secret in `ANTHROPIC_WEBHOOK_SIGNING_KEY`. Answering with a redirect from the old address backfires: Anthropic doesn't follow it and marks the endpoint `disabled` on that very attempt. The recorded `disabled_reason` is `auto-disabled: endpoint URL returned a redirect (3xx)`.